The monthly bill for a startup's data assistant keeps climbing, and the technical lead cannot say why. The assistant runs on the Messages API with a long list of tools, and her only idea so far has been to ask colleagues to use it less.

Three measures help an agent that uses tools spend less. The first is to measure the input tokens in each request. Input tokens are the units of text sent to Claude, and measuring them shows how large each request is. The second is to cache the tool definitions, the descriptions of the tools that the app sends to Claude. The third is to use programmatic tool calling. She can take the measurement first, then cache the definitions and adopt programmatic tool calling to bring the spending down.